Enterprise Frontier Safeguards (EFS, in beta) is reached by one of three routes, chosen by platform:

- **Amazon Bedrock:** access comes through AWS.
- **Claude Models on Google Cloud (Google managed):** access comes through the Anthropic account team, or the Anthropic sales team when the company has no account team.
- **Claude Platform, Claude Platform on AWS, and Claude Models on Google Cloud (Anthropic managed):** the company applies in the Verification Portal, Anthropic's site for applying to programs.